Customer-managed encryption keys (CMEK) on the Claude Platform operate at the level of the workspace. An admin attaches a key to each workspace that should use the feature, which encrypts certain data at rest with a key the organization owns. Anthropic states the result for the rest directly: "Workspaces without a key aren't affected."